**Narrowing a declared gateway block without breaking `/login`**

Adding a smaller, overlapping block in a `managed-settings.d/` drop-in doesn't narrow the public range where Claude Code accepts a Claude apps gateway. Drop-ins and `managed-settings.json` merge into a single list, and `/login` refuses the overlap, so edit the original entry instead. The merged list is also capped at four blocks, each an IPv4 first address with a prefix between `/8` and `/32`. Claude Code v2.1.268 or later runs these checks before contacting a gateway, on the managed setting `gatewayInternalNetworks`.